**We have two products: one on the Claude Agent SDK, one with a homegrown loop calling the Claude API. Which needs the "edits history" check for Claude Fable 5.2?**

The homegrown one. The check is for applications whose own code puts together the `messages` array; nothing changes where the Claude Agent SDK builds the requests.

On Claude Fable 5.2, the API's prefix check tests whether anything ahead of a thinking block (the `system` prompt, `tools` or an earlier message) changed after the model produced that block. A failure returns a 400 error reading `The block is bound to a different conversation`. To learn whether your loop alters earlier turns, run the test in the prefix check section of the Claude Fable 5.2 and Claude Mythos 5.2 migration guide.